**Q: So my Claude Code sessions have stopped accepting messages from other sessions, and I'm seeing a warning. Our admin did just edit the policy. What might have broken?**

A likely cause is an invalid `crossSessionInbound` value in your organization's managed settings. When that key is present but Claude Code can't accept its value, it's treated as `refuse`, the most restrictive option. Inbound cross-session messages are then refused until the value is fixed, and the developer sees a warning.

The repair has to happen in the managed source, so pass the warning along to your administrator. Output from `claude doctor`, which names each invalid entry's source and field, helps them find the mistake.